`caption-status` is a Zoom Video SDK for Web event that reports changes in caption status. The Zoom plugin's transcription guide shows five fields in its payload: `autoCaption` (auto-captioning enabled), `language` (caption language name), `lang` (language code), `sessionLanguage` (the session's transcription language) and `translationStarted` (translation active). An app subscribes to it on the SDK `client`.

```javascript
client.on('caption-status', (payload) => {
  const {
    autoCaption,
    language,
    lang,
    sessionLanguage,
    translationStarted,
  } = payload;

  console.log('Caption status:', payload);
});
```